# Build diary: a Go gateway that reaches Claude on AWS and Foundry

**Monday.** The gateway must send Claude requests to two platforms. I listed the platform subpackages of the Anthropic Go SDK (`github.com/anthropics/anthropic-sdk-go/v2`) to find mine. `bedrock` is for Amazon Bedrock. `vertex` and `googlecloud` are for Claude Models on Google Cloud, Google managed and Anthropic managed respectively. The two I need are `aws`, for Claude Platform on AWS, and `foundry`, for Microsoft Foundry. Of the five, the `aws` and `googlecloud` clients are in beta, so one half of the gateway rests on a beta client.

**Tuesday.** Our setup file already imports `github.com/aws/aws-sdk-go-v2/aws`. Adding Anthropic's `aws` package would put two packages with one name in the same file. An import alias separates them:

```go
import anthropicaws "github.com/anthropics/anthropic-sdk-go/v2/aws"
import "github.com/anthropics/anthropic-sdk-go/v2/foundry"
```

Now `aws` still means the AWS SDK package, and `anthropicaws` means Anthropic's.

**Wednesday.** I wrote the Foundry setup by copying the AWS line, `anthropicaws.NewClient(ctx, cfg)`, and changing the package name. That was wrong. The Foundry constructor is `foundry.NewClient(cfg)`, with a `foundry.ClientConfig` as its only argument. The `ctx` parameter exists on the AWS constructor and on `googlecloud.NewClient(ctx, cfg)`, but not here.

**Thursday.** Foundry credentials. The config names the `Resource` and authenticates with `APIKey`. A team that signs in through Microsoft Entra ID sets `AzureADTokenProvider` in place of the key. For my local runs I exported `ANTHROPIC_FOUNDRY_API_KEY` and `ANTHROPIC_FOUNDRY_RESOURCE`, which can be set instead of the `APIKey` and `Resource` fields.